**How many tokens did my call use? TypeScript SDK.**

Read the `usage` property of the response. In the Anthropic TypeScript SDK, the message returned by `client.messages.create` reports the exact token usage of that Claude API request, so you don't need to estimate it afterward:

```typescript
const client = new Anthropic();

const message = await client.messages.create({
  max_tokens: 1024,
  messages: [{ role: "user", content: "Hello, Claude" }],
  model: "claude-opus-5-6"
});
console.log(message.usage);
// { input_tokens: 25, output_tokens: 13 }
```

The object shown has two counts: `input_tokens` for the input side of the request and `output_tokens` for the output side. The values 25 and 13 are only an illustration, and `message.usage` holds the real numbers for each request you make.